**Q: Lead-finder skill, Small Business plugin: where does it look for manufacturers, nonprofits, property managers?**

For web research without Apollo, the industry table in Anthropic's lead-finder skill assigns three kinds of source to each. Manufacturing searches go to supplier directories, trade show exhibitor lists, and industry registries. Nonprofit searches go to grantmaker databases, state charity registries, and foundation 990 filings. Property management searches go to property records, apartment association rosters, and listing sites. The same table also has rows for trades and construction, healthcare, restaurants and retail, and professional services, under the column heading "Where the list lives."